**How do I point the `ant` CLI at Claude Platform on AWS? My commands run without errors, so I figure it's already working.**

The absence of an error doesn't prove it, because a missing workspace ID does not throw in the `ant` CLI. There is no client to construct for `ant`. Set two environment variables, the AWS region and your Claude workspace ID, and `ant` commands go to Claude Platform on AWS, the Anthropic-operated service on AWS infrastructure. The exception is `ant beta:worker`, which this routing does not cover. After setting the values, confirm the setup with `ant auth status`:

```bash
export AWS_REGION="..."
export ANTHROPIC_AWS_WORKSPACE_ID="..."
ant auth status
```